For CI/CD and other automation, Claude Code needs to be started and controlled by a program. A developer who has been defining subagents for code review or debugging and now wants Claude Code inside a build pipeline has a programmatic route available. The tool for running Claude Code that way is the Agent SDK.